**"Missed connections" and "ignored content" in Agent Skills: what's the difference?**

Both describe Claude skipping material, and weak signaling can be behind either, but they suggest different remedies.

A *missed connection* is when Claude fails to follow a reference to an important file. The file matters, so look at the link: it might need to be more explicit or more prominent.

*Ignored content* is a bundled file that Claude never accesses. Two explanations are possible. The main instructions may signal the file poorly, or the file may be unnecessary.

Treat these as likely causes and not as certain diagnoses. Watch how Claude actually uses the Skill, and base the change on what you observe.